# Dynamic workflows in Claude Code

A dynamic workflow is a Claude Code feature for tasks that need more agents than a single conversation can coordinate. Claude does not direct the work one turn at a time. It writes a JavaScript orchestration script for the task and hands that script to the Workflow tool, whose runtime executes it in the background.

## What the script does

The script starts subagents, either in parallel or in stages. As they finish, their results are stored in ordinary variables. The logic that connects one stage to the next, such as filtering results, looping over items or running a verification pass, is written as plain code.

## What a subagent is

Each subagent that the script spawns is a full Claude Code agent. Three properties define its starting position:

- Its context is clean when it begins.
- The only prompt it sees is the one the script gives it.
- It works in the session's working directory, with the tool allowlist that the user configured.

A subagent therefore does not see the conversation that led to the workflow unless the script's prompt includes that information.

## Why the plan lives in code

Moving the plan out of a model's context window and into a script has practical effects. Every item on a list receives the same treatment, because the same code handles each one. Verification happens because the script contains a verification step. Scale grows too: one run can coordinate dozens to hundreds of agents.